A hosted scan (beta) from Claude Security examines a connected repository without any request going to the organization's AI security server. An engineer then opens a session to fix a finding, and that session is governed, as is the Claude Security plugin in Claude Code. Smart reports split similarly: the server gets a say over the text and uploads a user supplies when creating a report, while the model calls that build the report aren't sent to it. These distinctions mark out what Inference hooks govern in a Claude Enterprise organization.